**`bound to a different conversation` and the other test results**

`bound to a different conversation` is the wording of the Claude API's 400 error for a thinking block that fails the prefix check, meaning the content before it changed. To test a model such as Claude Sonnet 5.5, change `system`, send the beta header `thinking-binding-controls-2026-08-01`, and leave `prefix_mismatch_behavior` unset.

| Response | Meaning |
| --- | --- |
| That 400 error | The error case |
| 200 with `thinking_mismatch_allowed` entries in `input_transformations` | No error, and failing blocks reached Claude |
| 200 with an empty array | Nothing failed, so the test shows nothing |

After an empty array, confirm that the conversation holds that model's thinking block.